**Retrying Archive Tunnel after a timeout**

*My cleanup job timed out in the middle of archiving an MCP tunnel via the Claude API, so I don't know whether the request went through. Is it safe to just send it again?*

Go ahead and resend it. If the first request succeeded, the tunnel is already archived, and repeating `POST /v1/tunnels/{tunnel_id}/archive` against an already-archived MCP tunnel changes nothing and returns the tunnel. If the first request never arrived, the retry performs the archival. Either way you don't need to check the tunnel's state before retrying. Remember that the first successful call is irreversible, and include `anthropic-beta: mcp-tunnels-2026-06-22` on the retry too, since the research-preview Claude Tunnels API requires that header.